**Q: I came across something called Owkin while browsing plugins for Claude. What is it, and who is it meant for?**

Owkin is listed as a plugin in the Claude marketplace, at claude.com/marketplace/plugins/owkin, and it lets you interact with AI agents built for biology. The company behind it, also called Owkin, describes its work in that listing: it says it builds AI agents for biology to accelerate drug discovery and de-risk clinical trials. Those two aims are Owkin's own description of its purpose. As for the audience, the listing speaks of researchers as the people who use HistoPLUS, the agent that the Owkin connector currently powers.